**Troubleshooting: missing spend or credit information on the Claude for Government Analytics page**

*Symptom: the page shows requests and tokens but no spend.*
Check which view is selected. Apart from the beta **Breakdown** tab, Analytics displays one kind of seat tier at a time, and the **Anthropic-managed tiers** view has neither spend figures nor a credit panel. Switch to **Self-managed tiers**, where estimated spend appears beside requests, input tokens and output tokens.

*Symptom: the view is Self-managed tiers, yet the credit panel is absent.*
The panel has its own condition. It appears when your organization manages its billing account, or when your organization is the only one on that account. If you share an account that your organization does not manage, you will not see it. Tenant administrators are the exception, since they see the panel in either case.

*Symptom: the balance dropped by more than was spent.*
The panel shows **Credits remaining** for the account your organization draws from. Beneath that figure are two amounts: how much was used and how much expired. Look at the expired amount.

*Symptom: the panel shows no upcoming expiry.*
The amount that expires next and the last day you can use it are displayed when credits expire within 30 days. That date is given in UTC.

*Symptom: a badge has appeared or changed.*
**Low balance** shows up as the balance runs low. When no credits remain, **Depleted** takes its place.